**I keep seeing the Human Design plugin for Claude described as making interfaces feel less machine-made, which sounds a bit vague to me. What does it actually claim to do?**

Its Claude marketplace listing names six things. The Human Design plugin gives each project its own design identity, and it uses colour that fits the business domain. It covers every interaction state and uses real photographs. For movement, the listing promises "scroll motion that costs no speed or SEO," SEO being search engine optimisation. The last item is Chrome renders that measure the result. All six are the listing's own claims, offered in support of interfaces that look made by a person for the product rather than generated.